`references/calendar.md` is a reference file in the rest-api skill of the Zoom plugin, a partner-built Claude plugin kept in the GitHub repository anthropics/knowledge-work-plugins. The file is an endpoint inventory for the Zoom Calendar API, meaning a list of the operations that the API exposes. It mirrors the official Zoom API Hub OpenAPI document for Calendar, and its HTTP methods and paths are generated from that document's `paths` object.